**New to this. When a tool request comes back from the Claude API, how can I tell whether Claude asked for it itself or its script did?**

Read the `caller` field, which every `tool_use` block includes to show how the tool was called. A traditional call made by Claude directly looks like this:

```json
"caller": { "type": "direct" }
```

A call made through programmatic tool calling, meaning code that Claude wrote called your tool from inside a code execution container, looks like this:

```json
"caller": {
  "type": "code_execution_20260120",
  "tool_id": "srvtoolu_abc123"
}
```

Branching on `caller.type` separates the two cases. The programmatic form also carries a `tool_id`, which identifies the code execution run behind the call. Programmatic calls require the code execution tool at version `code_execution_20260120` or later.